**Q: What does the final recommendation from the initiating-coverage skill's valuation task contain, and can I treat it as advice?**

Step 6 of the Task 3 workflow in anthropics/financial-services produces an investment recommendation block. It states the current price as of a date, a 12-month price target, the upside or downside percentage, a rating, the valuation methodology with method weights, and the time horizon. The made-up example shows a $42.00 current price, a $59.00 target, +40.5% and BUY / OUTPERFORM. It should not be treated as advice. The repository's README says nothing in it constitutes investment advice, that the agents draft analyst work product for review by a qualified professional, and that "every output is staged for human sign-off."